**Repeat trials in an effort sweep**

Repeat trials settle close results in a Claude API effort sweep. With each setting run only once, a gap of a task or two in pass rate, or of cents in mean cost, falls within noise and cannot rank the settings. The extra runs are limited to the settings still in contention, and they are proposed together with what they will cost.